# Preflight Checklist: Memory Stores on a `self_hosted` Environment

Memory stores (public beta) give Claude Managed Agents sessions text documents that persist from one session to the next. Work through these checks before using them on a self-hosted environment.

1. **Confirm the platform.** Memory stores are not available on self-hosted environments on Claude Platform on AWS or Claude Models on Google Cloud (Anthropic managed).

2. **Confirm the worker.** The SDK worker, `EnvironmentWorker`, exists for Python, TypeScript and Go, and it is the component that downloads and syncs stores. The `ant` CLI worker does not mount them.

3. **Trim the resource list.** Attachment works as it does on cloud sandboxes: put the store in `resources[]` when you create the session. Remove `file` and `github_repository` entries, since `memory_store` is the only resource type that self-hosted environments accept.

4. **Plan for delay.** The worker places a downloaded copy of each store at `/mnt/memory/<store-name>/` and reconciles it with the store on an interval. This is not a live mount, so another session sees a write only once a sync has happened.

5. **Know who wins a conflict.** When the local copy and the store disagree, the conflict resolves in favor of the store.

6. **Understand what `"read_only"` covers.** The `access` field defaults to `"read_write"`, which allows creating, editing and deleting files. With `"read_only"`, the worker's `write` and `edit` tools and the upload path do the enforcing. The filesystem does not, so a `bash` command can still modify the local files. Cloud sandboxes differ here, because they enforce read-only access at the filesystem level.